Asset Balances with Time Capsule (`HISTORICAL_BALANCE`) is a TRES Finance report that reconstructs balances at any past date without needing a prior commit. The tres-report-advisor skill in the TRES Finance plugin for Claude Code calls it best for most users who want historical balances. The other option, Asset Balances - Archives (`ARCHIVED_BALANCES`), pulls from actual commit snapshots and suits cases that need the exact data collected at that time. If no commit exists for the target date, Archives has no data but Time Capsule does.